Devon administers Claude add-ons for a law school's staff. A Java tool and a few shell scripts control who gets which add-on installed, all through beta calls. After an upgrade, the call named `set` can no longer be found.

Anthropic Java SDK 3.22.0 (2026-12-14) added support for plugins and plugin marketplaces outside beta. As part of that change, the beta method and the CLI command that write a plugin's installation setting were renamed from `set` to `update`, the name they have outside beta. Devon replaces `set` with `update` in the Java tool and in the scripts that run the CLI.

The beta plugins methods and commands also stopped sending the `ce-plugins-2026-09-01` beta header, which the API no longer needs. Devon does not have to add that header back by hand.